**Q: I write my own skills. What does legal-builder-hub offer for evaluating one, and what does it measure against?**

Use the QA command in the legal-builder-hub plugin, which is in Anthropic's GitHub repository anthropics/claude-for-legal:

```
/legal-builder-hub:skills-qa
```

It evaluates a skill against the Legal Skill Design Framework. As the plugin's cold-start-interview skill describes it, the framework covers nine design parameters, three failure modes and a trust-surface check. That skill presents the command under the heading "Evaluate a skill against the design framework". Users who call themselves builders in the setup interview, meaning that they write their own skills, are pointed to the raw registries and the skills-qa framework as their starter pack.